In the Anthropic PHP SDK, `withCredentials` is a static method on `Bedrock\Client`. It accepts four named arguments (`accessKeyId`, `secretAccessKey`, `region` and `securityToken`) and returns a client for Claude on Amazon Bedrock's `bedrock-runtime` endpoint.

```php
<?php

use Anthropic\Bedrock;

$client = Bedrock\Client::withCredentials(
    accessKeyId: getenv('AWS_ACCESS_KEY_ID'),
    secretAccessKey: getenv('AWS_SECRET_ACCESS_KEY'),
    region: 'us-west-2',
    securityToken: getenv('AWS_SESSION_TOKEN'),
);

$message = $client->messages->create(
    maxTokens: 256,
    messages: [
        ['role' => 'user', 'content' => 'Name three uses for a paperclip.']
    ],
    model: 'global.anthropic.claude-opus-4-6-v1',
);
echo $message->content[0]->text;
```

Claude Opus 4.6 belongs to the models numbered 4.6 or lower, which don't support API version `2026-10-21` on Bedrock. The latest SDK sends that version by default and can receive a 400 error, so pin the last major SDK version before it.